Noor is prototyping a Model Context Protocol (MCP) server for her game studio and wants to advertise a reusable template for writing character dialogue. She has no artwork or polished wording yet and asks how little she can send.

Each entry in a `prompts/list` result is a `Prompt`, which in MCP specification 2026-07-28 describes a prompt or prompt template that the server offers:

```ts
interface Prompt {
  icons?: Icon[];
  name: string;
  title?: string;
  description?: string;
  arguments?: PromptArgument[];
  _meta?: MetaObject;
}
```

The string `name` is the only required field, so Noor can start with that alone. Later she can add `title`, a `description` of what the prompt provides, and `arguments`, an array of `PromptArgument` objects used for templating the prompt. The `icons` array of `Icon` objects and the `_meta` field, a `MetaObject`, are optional too.